A Claude project is a workspace with its own instructions, files and chats. On a Team or Enterprise plan, sharing a project shares its instructions and files, not the chats in it. A project that is made public becomes visible to everyone in the organization, and not to anyone outside it. Owners decide whether projects can be shared or made public at all.